A quality engineer needs nonconformance reports to follow the layout her plant already uses, so the Word copy looks like every other one in the binder.

In Claude for Manufacturing, a controlled document (such as a customer quote, an NCR or an 8D) keeps the structure that the `onboarding` skill captured. `onboarding` is the setup skill, started by saying "set us up", and it takes a drop of whatever documents the plant has to hand. The shared reply rules then give two cases. Where the captured example is a `.docx` in the documents folder, the skill starts the Word copy from that file. Otherwise it uses a plain layout and keeps the "template not on file" flag that the document already carries, so the missing template stays marked on the copy she receives.